SEP-2640 is the Skills Extension proposal for the Model Context Protocol (MCP), and its status is Final; it was merged on September 13, 2026. With the extension published, the Skills Over MCP Working Group now concentrates on three things: supporting implementations, interoperability, and the evolution of the published extension.